An alert that treats "no row for the last hour" as "traffic has stopped" can fire wrongly when it reads from the beta Usage and Cost Analytics API on Claude Platform. Data for the newest period may still be on its way, leaving that period without rows. Quiet periods look the same in the response, since a `time_bucket_width` bucket containing neither usage nor cost is left out rather than returned with zeros.